**Q: What goes on the student handout from k12-check-for-understanding, and what stays off?**

The checklist in Anthropic's `k12-check-for-understanding` skill keeps the student file to a short list: the prompts, the choices or response space, and the name/date line. Nothing else belongs there. The explanation of what each response reveals and what to do next is the job of the second file, the teacher guide. One further restriction covers both documents. Neither the student file nor the teacher guide may carry a provenance marker or name a source.